When a component or app that embeds the Zoom Meeting SDK through Web Component View is torn down, its listeners and subscriptions should be removed. Leaving the meeting and releasing SDK resources should both happen cleanly. Ahead of any release update, the quarterly version enforcement windows deserve another look. The Zoom plugin's preflight runbook, in Anthropic's knowledge-work-plugins GitHub repository, groups these tasks together as its cleanup and upgrade posture check.